A presentation designer who maintains an advisory firm's slide master has handed it over for conversion and asks what will happen to it and what comes back. The ppt-template command, in the financial-analysis plugin of Anthropic's anthropics/financial-services repository, sets out the sequence for Claude.

First Claude analyzes the template's structure, meaning its layouts, placeholders and dimensions. Next it generates a skill directory containing `assets/` and `SKILL.md`. It then creates an example presentation, whose purpose is to validate the result. After that it packages the skill, and the last step is delivering the packaged skill to the user. The designer can therefore expect a packaged, self-contained PPT template skill based on his PowerPoint file, with validation through an example presentation coming before packaging.